Which address and which fields does a server use to hand over login values before redirecting? A Python engineer on a ski-lesson booking service asked this while adding sign-in with Claude (beta; endpoints and parameters can change).

The call is a pushed authorization request: an HTTP `POST` to `https://auth.claude.com/v1/oauth/par` with a JSON body. No SDK covers `auth.claude.com`, so `httpx` makes it:

```python
response = httpx.post(
    "https://auth.claude.com/v1/oauth/par",
    json={
        "response_type": "code",
        "client_id": CLIENT_ID,
        "redirect_uri": REDIRECT_URI,
        "scope": "openid email",
        "state": state,
        "nonce": nonce,
        "code_challenge": code_challenge,
        "code_challenge_method": "S256",
        "client_assertion_type": JWT_BEARER,
        "client_assertion": client_assertion(),
    },
)
```

`CLIENT_ID` and `REDIRECT_URI` are the app's own values, `JWT_BEARER` holds the assertion type, and `client_assertion()` returns the short-lived JWT from the identity provider. A public client drops the last two fields, and an app with a client secret sends `client_secret` in their place.